**When Claude Opus 5.6 calls a refusal a mistake**

Users can end up unsure whether a refusal was correct if Claude Opus 5.6, told mid-conversation that a classifier stopped it, says the stop was wrong. To make that rarer, follow the stopped response with a `user` message explaining that a safety classifier caused the stop, not a tool or API error, that the remainder was withheld, and that unfinished tool calls never ran. This refusal note also directs the model not to reproduce the content even reworded, to accept the stop as right, and to tell the person an automated safety check intervened without speculating about the reason.